`slack_channel_set_up_settings_conflict` signals that another change overlapped a Slack channel setup request in the Claude Tag API, a beta for Claude Enterprise organizations only. The request returns `409` and stores no setting, apart from the reply mode exception. Its message says that the settings changed, that the place (a channel or workspace) was removed, or that the channel changed while the request ran. Send the setup request again if it's still needed, and don't rely on the channel ID that was returned.